An agent, an environment and a memory store can each be declared in a single file. In the claude-quickstarts docker-memory demo from Anthropic, `memory_stores/user-preferences.yaml` declares the store, `environments/self-hosted.yaml` declares the self-hosted environment, and `agents/memory-demo.md` declares the agent, with settings in its frontmatter and the system prompt as its prose. The command that reads these files, displays a plan and builds the three resources after the user's approval is `ant apply`.